Which price list applies when a long answer is finished over three requests instead of one? A driving-school software company asked this while budgeting for study manuals that Claude generates. Some schools are served through the Claude API and others through a cloud platform.

The manuals rely on Resumable Messages, a beta feature for continuing a paused turn with resuming requests. The API bills each request of the turn that it serves, retries included, at the rates of the model in use. Those rates are listed per model in model pricing. For a deployment on a cloud platform, the place to look is cloud platform pricing.

The company's spreadsheet therefore needs the model's rates from the right list for each deployment, applied to every served request. It should also allow for earlier output, which is billed as input when the model sees it on a resuming request.